**How many MCP servers can one agent have?**

*We have a few dozen internal MCP servers. Can a single Claude Managed Agents agent list them all?*

Not if there are more than 20. In Claude Managed Agents (beta), one agent can declare up to 20 Model Context Protocol (MCP) servers in its `mcp_servers` array, so pick the ones this agent needs.

Names matter as well: no two entries in that array may share a `name`. If two of your servers would naturally both be called `tickets`, give them distinct names such as `tickets-support` and `tickets-eng`. Each declared server must also be referenced by an `mcp_toolset` entry in `tools` whose `mcp_server_name` matches.